**List Workspace Rate Limits and Set Workspace Rate Limits**

List Workspace Rate Limits and Set Workspace Rate Limits are the Claude API beta endpoints for rate limits at the workspace level. The first is a `GET` that lists a workspace's rate limits. The second is a `POST` that sets or clears rate-limit overrides, and each request applies to one rate-limit group in the workspace. Its path adds `{rate_limit_id}` after `rate_limits`.

```
GET  /v1/organizations/workspaces/{workspace_id}/rate_limits
POST /v1/organizations/workspaces/{workspace_id}/rate_limits/{rate_limit_id}
```